A district technology lead has switched on the standards connector for Claude for Teachers and wants to know whether Claude is supposed to look up a standard or may simply write from memory when adapting a reading or science lesson.

The `k12-lesson-differentiation` skill in the anthropics/k12-teacher-skills repository adapts an existing lesson into below, at and above tiers. Its reference file for the Learning Commons Knowledge Graph tells Claude to make the English Language Arts and Science calls before drafting whenever the connector is available, and it labels skipping them while connected a critical failure.

The skill also tells Claude to note any standard code that the source lesson names. For science, that code is an NGSS Performance Expectation code. When a code is present, the standard is resolved by searching for it:

```
find_standard_statement(code=<code>, academicSubject="<subject>")
```